REVIEW.md in anthropics/terraform-provider-anthropic, the repository of the Anthropic Terraform provider, asks reviewers to include an example in a breaking-change finding when the break is not obvious. The example is the smallest configuration that shows the break, and it is written against the base branch, which the review treats as released. It is added to the resource type, attribute path, class of break and user-visible symptom that the finding already names.